A developer at a small game studio asked her Claude Agent SDK agent to rename some asset files. The agent read the files without trouble, but every attempt to change them was refused. She hadn't written any approval logic and assumed the agent would simply proceed.

Her agent is in the `default` permission mode, which grants no approvals based on the mode itself. A call that needs approval and matches no allow rule triggers the `canUseTool` callback, the function an app supplies to decide such calls. Claude Code denies any tool call needing approval unless something approves it: an allow rule, a hook, the `canUseTool` callback, or a permission prompt tool. With none of these in place, the changes were denied.

She can approve calls in advance with `allowed_tools` (TypeScript: `allowedTools`), or supply a `canUseTool` callback that decides each one as it arrives.